# Troubleshooting: the main agent's calls pass, the subagent's are refused

**Setup:** self-hosted Claude Managed Agents sends agent tokens (short-lived JWTs that name the agent) to an MCP gateway. Tool calls from one agent succeed, and calls from its subagent fail.

**Cause 1: no rule for the subagent's ID.** The gateway grants access by `agent_id`, the claim holding the agent's ID in the API. Subagents require rules for their own IDs. Add one if the subagent should have access.

**Cause 2: the tool's rule depends on the caller.** With single sign-on, a tool call's token can carry `actor_sub` and `actor_iss`, which identify the caller that created the session. A subagent's call is among the tokens that can come without `actor_sub`. Others include:

- the token of a tool listing
- every token of a session created by the server API key

Here the refusal is correct. When a rule turns on the caller and the tool call has no `actor_sub`, the gateway should refuse it. If you review the rule, keep in mind what the claim proves. It names the session's creator and does not show that this person approved the call, because each call is chosen by the model.

**Cause 3, if failures look random: replay protection.** A gateway that rejects a `jti` on second sight breaks legitimate traffic from any agent, since a single tool listing or call may need several requests under one token. Accept the repeats.

**A pattern to avoid.** Do not have the gateway hand the agent token on to the tool behind it. A gateway calls each tool with its own credential, and the token goes no further.